Which calls are still running, and how long has each taken? The Claude Messages API won't answer either question for a slow tool whose result is delivered later. It derives each call's state purely from the conversation, with no timeout measured and no connection kept alive while waiting. An application must execute the job itself, keep its own record of unfinished calls, do the waiting, and submit every result once available. That division of labor is how async tools operate.